**Claude Code v2.1.196: the `/context` fix for Amazon Bedrock**

Claude Code v2.1.196 is the version to update to when `/context` shows zero token counts on Amazon Bedrock. The `/context` command counts tokens per tool group through the Amazon Bedrock count-tokens API. Before v2.1.196, the tool schemas that Claude Code sent carried fields that this API doesn't accept. Amazon Bedrock rejected the request, and every tool group showed 0 tokens. Updating to v2.1.196 or any later version fixes the problem.